The head of a post-sales team notices that the same long routines eat his staff's weeks: flagging accounts in trouble, running the steps before a contract renews, assembling material for review meetings, and pursuing growth in existing accounts. Each takes several steps, and he wonders whether an AI model could carry them through. The Gainsight (CS) listing in the Claude marketplace makes a claim on this point. It says the connection between Claude and Gainsight CS can "power autonomous, multi-step workflows for risk escalation, renewal playbooks, QBR prep, and expansion plays." Those four uses match his list, with QBR prep being the preparation for business reviews. The same listing describes both querying Gainsight CS data and writing changes back to Gainsight.